# Startup timeline for a Zoom Video SDK Flutter app

Several checks in the Flutter troubleshooting guide of Zoom's partner-built Claude plugin concern the order in which things happen. Arranged as a sequence, they describe what should be true at each stage of startup.

**Before init or join: permissions.** The app requests its runtime permissions, the ones that a user grants while the app is running. The guide names camera, microphone, and Bluetooth connect on newer Android versions. It lists this among the checks for a failed SDK initialization.

**Before critical actions: the event listener.** The SDK reports to the app through event callbacks. To handle them consistently, the guide says to register the event listener before critical actions. Listeners should not be scattered across multiple widgets, and callback dispatch should be centralized into one state path.

**At initialization: `initSdk`.** When this stage fails, the guide says to confirm that `InitConfig`, the initialization config, uses this setting:

```
domain: "zoom.us"
```

The app should also catch `PlatformException` from `initSdk` and log three fields of the exception: `code`, `message` and `details`.

**At join: `joinSession`.** This call belongs after initialization has completed, and the guide tells a developer whose join fails or stalls to verify that order. Two further checks apply to the same symptom. One covers the JWT (JSON Web Token): validate both its generation and its expiry. The other covers the input: `sessionName` and the join config fields have to be valid.